**We're planning to rename `cli` to `code` in our Claude apps gateway policies this week. Our people use Claude Desktop's Code tab. Is it just a find-and-replace?**

Do one thing first: deploy the client-side managed settings to the machines that run Code tab sessions, and rename the key afterward. A policy's `code` settings apply in the Code tab only when the Claude Code managed settings on the session's machine name your gateway. Over SSH, that means the remote host.

Reversing the order has consequences when the policy has a `desktop` key and Claude Desktop is 2.9939.2 or later. Over HTTPS with bundled Claude Code v2.1.296 or later, the Code tab doesn't start. With an earlier bundled version, or over plain HTTP, it starts without your `code` settings.